**`web_fetch_tool_result` block (Claude Messages API)**

`web_fetch_tool_result` is the content block that holds the outcome of a `web_fetch` server tool call. Its `content` is either a `web_fetch_tool_result_error` or a `web_fetch_result`. A `web_fetch_result` has three parts: `content`, the fetched material as a `document` block, `url`, the fetched content's URL, and the optional `retrieved_at`, an ISO 8601 timestamp of when the content was retrieved.

```json
{
  "type": "web_fetch_tool_result",
  "tool_use_id": "srvtoolu_04",
  "content": {
    "type": "web_fetch_result",
    "url": "https://example.com",
    "content": {
      "type": "document",
      "source": {"type": "text", "media_type": "text/plain", "data": "Page text"}
    }
  }
}
```